**Q: I've used Claude Code for a while and I'm now setting up the Legal Productivity Plugin in Cowork. I take it our playbook file has to sit in a `.claude/` directory there too?**

A: Not in Cowork. The Legal Productivity Plugin (anthropics/knowledge-work-plugins) reads your organization's negotiation playbook, risk tolerances and standard terms from a local settings file named `legal.local.md`, and the location depends on the application. In Cowork, Anthropic's agentic desktop application, you save the file in any folder that you have shared with Cowork via the folder picker, and the plugin finds it automatically. The `.claude/` location applies to Claude Code, where the file goes in your project's `.claude/` directory. The file name is the same in both cases.